**Q: I inherited a service pinned to Claude Sonnet 4.6. What are its limits, and which thinking mode should I be using?**

Claude Sonnet 4.6 is a previous-generation model in the Sonnet line; the current Sonnet is Claude Sonnet 5.6. Sonnet 4.6 has a context window of 1M tokens, and it can produce up to 128K output tokens.

For thinking, the reasoning step before the reply, Sonnet 4.6 supports adaptive thinking, and that is the recommended mode. In a Claude API request, the value looks like this:

```json
"thinking": {"type": "adaptive"}
```

On size limits alone, Sonnet 4.6 and Sonnet 5.6 match, as both offer 1M context and 128K maximum output.